# Sign-in state and API keys under allowedAdminConsoleOrgUUIDs

`allowedAdminConsoleOrgUUIDs` is a Claude Code managed setting, available from version 2.1.336, that names an organization whose Enterprise Admin Console a computer follows while developers keep an Anthropic API key. Whether Claude Code uses that key depends on which of three states the developer is in.

In the first state, the developer has no sign-in, either because they never signed in or because they ran `claude auth logout`. Claude Code then relies on `ANTHROPIC_API_KEY`, `ANTHROPIC_AUTH_TOKEN`, or `apiKeyHelper`. This doesn't hold when `enforceAnthropicSignIn` is also among the managed settings.

In the second state, the developer is signed in, and the console governs the computer. The admin's connection is the provider or gateway that the console names for model requests. As long as Claude Code uses it, requests travel there and the key plays no part. If Claude Code isn't using the connection, the outcome depends on the key: one meant for the Anthropic API still sits unused, whereas one that accompanies an address set on the computer keeps working. An unused key isn't a hidden key. Hooks and MCP servers are still given `ANTHROPIC_API_KEY` and `ANTHROPIC_AUTH_TOKEN` during a signed-in session.

The third state begins when a sign-in to the organization ends. It differs from being logged out: a key doesn't get the developer past it, and Claude Code refuses to start until the developer completes one of the steps for an ended sign-in.